`~/.claude/plugins/known_marketplaces.json` is the registry file in which Claude Code records the plugin marketplaces you have added. Plugin commands that depend on this list, `claude plugin install` among them, need a usable copy of the file. When Claude Code can't use it, the command fails with one of two messages: `Failed to load marketplace configuration` or `Marketplace configuration file is corrupted`. Versions before v2.1.246 didn't report this failure from `claude plugin install`.